The Claude Duet (research preview) phone app, a standalone app for iOS and Android, has tabs at the bottom of the screen for keeping track of your work. Chat holds your main thread, Tasks shows what the agent is working on, and Make is where finished work appears. Beyond those tabs, you can add channels for separate topics.